Showing "Read the contracts" instead of `wrph_01Kd3a1f3` takes a lookup table. When a workflow run (an execution of a multi-agent program written by a Claude Managed Agents beta agent) is created, its event lists phases with an `id` and a `name`. Later phase events identify the phase by ID. A Python client therefore saves each `phase.name` keyed by run ID and `phase.id`, and falls back to the bare ID if nothing matches `(event.workflow_run_id, event.workflow_run_phase_id)` on `workflow_run.phase_started`.

```python
phase_names = {}  # (run ID, phase ID) -> phase name

with client.beta.sessions.events.stream(session_id) as stream:
    for event in stream:
        if event.type == "workflow_run.created":
            for phase in event.phases:
                phase_names[event.workflow_run_id, phase.id] = phase.name
        elif event.type == "workflow_run.phase_started":
            key = (event.workflow_run_id, event.workflow_run_phase_id)
            print(phase_names.get(key, event.workflow_run_phase_id))
```